**Q: Does Anthropic see its buying agent as a standalone project, or as part of something broader?**

Carl Johnson, a sales development leader at Anthropic, presented it as a beginning. The buying agent, built on Claude Managed Agents (beta), handles inbound sales: a prospective customer describes what their team needs, and the conversation ends in a purchase, a hand-off to a sales rep, or a quick answer. Near the end of his September 30, 2026 article, "How Anthropic's sales team rebuilt inbound with Claude Managed Agents," Johnson wrote, "The buying agent is our first step toward agents across the whole customer relationship." That sentence states a direction for Anthropic as of that date, with the buying agent as the initial piece.